**`x-claude-code-managed-settings-checksum`**

`x-claude-code-managed-settings-checksum` is a header that Claude Code 2.1.327 added to its gateway hint headers. Claude Code sends it where managed settings set the following variable:

```
CLAUDE_CODE_GATEWAY_HINT_HEADERS=1
```

This applies to managed settings that already had the variable set, as well as to those that set it later, so existing setups with the variable in place also send the new header.